The `auth` object, spelled `Auth` in the C# and Go SDKs, carries the secret when you add a credential to a Claude Tag Bundle. The request also includes a name and the outside service's hosts. Once the credential exists, Claude can use it with every HTTP method. Its reach extends to every path unless the request supplies path prefixes. This applies to the Claude Tag API, a beta limited to Claude Enterprise organizations.